A blogging platform lets Claude save drafts through a tool. One day a post is stored with its last paragraphs missing, although the Zod check raised no complaint.

In the beta tool runner of the Claude TypeScript SDK, a tool input truncated by `max_tokens`, for instance, can still pass schema validation. The turn's `stop_reason` reveals the problem. When a turn holds a `tool_use` block (a tool call) and ended with anything other than `tool_use` or `pause_turn`, the loop should stop before the runner executes the call. Inside the outer loop over the streaming runner:

```typescript
class TruncatedToolInput extends Error {}

const message = await messageStream.finalMessage();
const hasToolUse = message.content.some((b) => b.type === "tool_use");
if (hasToolUse && message.stop_reason !== "tool_use" && message.stop_reason !== "pause_turn") {
  throw new TruncatedToolInput(`tool input cut off by ${message.stop_reason}`);
}
```

The surrounding `catch` rethrows `TruncatedToolInput`, so this error is not retried.